**We want to script our organization's telemetry destinations instead of handling them one by one. What does the Anthropic Python SDK give us?**

Use `client.organization.telemetry_destinations`, which covers the lifecycle of a destination:

- `create(**params)` sends POST /v1/organizations/telemetry_destinations.
- `retrieve(destination_id)` sends GET /v1/organizations/telemetry_destinations/{destination_id}.
- `update(destination_id, **params)` sends POST to that same per-destination path.
- `list(**params)` sends GET /v1/organizations/telemetry_destinations.
- `delete(destination_id)` sends DELETE to the per-destination path.

The first three return a `TelemetryDestination`. Listing returns `SyncPageCursor[TelemetryDestination]`, a cursor-paginated page, and deleting returns `DeletedTelemetryDestination`.

```python
destinations = client.organization.telemetry_destinations.list()
destination = client.organization.telemetry_destinations.retrieve(destination_id)
deleted = client.organization.telemetry_destinations.delete(destination_id)
```

The variable `client` stands for your SDK client.